**Comparison: single measures and the measures taught in "From Claude Code to an AI-native SDLC"**

Two lessons in Anthropic's on-demand webinar "From Claude Code to an AI-native SDLC" concern measurement of the software development lifecycle (SDLC). In both, the webinar teaches something other than reliance on one kind of number.

| What is being measured | Single-measure approach | What the webinar teaches |
|---|---|---|
| Maturity of the lifecycle | Chasing one maturity score | Rating each stage of the lifecycle separately |
| Starting point (baseline) | A speed measure standing alone | Pairing every speed measure with a quality measure |

**Maturity.** A single maturity score sums up an entire lifecycle in one figure. The webinar shows how to rate the stages individually without pursuing such a score.

**Baseline.** A baseline is a record of where things stand at the start. In the version the webinar teaches, no speed measure goes unaccompanied, because each one has a quality measure as its partner.

Both lessons sit within the premise that Anthropic states for the session. An organization's engineers may already be using Claude Code, yet the faster code still waits on review queues, change boards and release windows. Separate ratings describe the lifecycle stage by stage, and the paired baseline records quality next to speed.